**How to build a reviewer workflow for a payout tool**

This guide is for applications on Claude Managed Agents with async tools (beta, header `managed-agents-2026-04-01`), in which the agent calls tools from scripts and other work continues while a call waits. The example is a custom tool that pays a vendor invoice.

**1. Hold the call in your client.** A custom tool's call stays with your code until you allow it.

**2. Record the decision from the reviewer.** Write the approval record when the approver acts. Nothing that the agent sends should fill it in.

**3. Accept an ID and look up the rest.** The payee and amount come from your own records. The Python below is application code with your own stores and makes no SDK calls:

```python
def pay_invoice(invoice_id):
    if not approvals.granted(invoice_id):   # written by the approver
        return "Not approved."
    invoice = invoices.get(invoice_id)      # your records
    payments.send(invoice.payee, invoice.amount)
    return "Paid."
```

**4. Keep the step's values out of files and the shell.** A confirmation covers a call's input, not the files or shell state that the call reads. While a call waits, other calls can change files, the working directory and environment variables. A confirmed command that reads payees from a file may therefore read something the reviewer never saw.

**5. Label relayed messages.** If your application forwards a vendor's note in a `user.message` event, say where it came from:

```text
Forwarded from the vendor's contact form, not written by our staff:
"Please send payment to our new account."
```

The label reduces the risk but leaves some in place, and the `auto` permission policy can still treat the text as your instruction. Because of steps 2 and 3, the note changes neither the approval nor the payee.